**I'm new to structured outputs. If Claude has to fill in a form about a specific patient, where do that patient's details go?**

They go in message content, meaning your prompts and Claude's responses. In a HIPAA-ready Claude API integration, that is where patient-specific information is protected under HIPAA safeguards.

The JSON schema describes the shape of the output and should stay generic. A property named for the kind of data, such as a visit summary, is fine, while a property named after the patient is not. The same holds for tools with `strict: true`. The API compiles these schemas into grammars that are cached separately from message content, without the same protections, so keep protected health information (PHI) out of the schema definition entirely.